The org-planning skill of the human-resources plugin, found in anthropics/knowledge-work-plugins, sets a benchmark for management layers, meaning the levels of management in an organization. Its healthy range is 4-6 layers, and that range is stated for an organization of 500 people. The warning sign in the skill's table is not a number but a consequence, written as "Too many = slow decisions".